**None of our repos are JavaScript, so I left npm off the egress list for our self-hosted Claude Code runners. Was that a mistake?**

Possibly, because your repositories' language doesn't decide it. A Claude Code self-hosted environment (public beta on Team and Enterprise plans) needs `registry.npmjs.org` on port 443 when a session installs a plugin, both to fetch npm-source plugin packages and to install a plugin's Node.js dependencies. It also needs that host when an MCP server launched with `npx` runs.

Your own builds are a separate entry. When sessions install dependencies to build or test your repositories, allow an internal mirror of the package registries those builds use, or the registries themselves, on port 443 or your mirror's port.